**When Claude API prompt caching pays off**

Prompt caching in the Claude API saves money under two conditions: the prefix is long enough to meet the model's minimum length, and it is read again within five minutes. The prefix is the request text from the start through the block marked with `cache_control`. Even one cache read is enough to come out ahead, and every further read saves more. A prefix sent only once costs extra for the cache write and saves nothing.